A forward proxy for a Claude Enterprise MCP tunnel is the HTTP proxy on your own network that carries the tunnel stack's outbound connections to Anthropic. It is separate from `mcp-proxy`, the stack's own proxy. One setting applies to every such forward proxy, whether or not it intercepts TLS: it must put no time limit and no size limit on the connection. Include this requirement when you ask your network team for the forward proxy settings.